**Why is Windows ruled out? Memory is just files, right?**

*I expected a self-hosted Claude Managed Agents worker to write memory store contents anywhere it can write a file.*

The limit comes from how those files get opened. The worker, which downloads memory stores into your sandbox and syncs changes back, requires the `O_NOFOLLOW` flag whenever it opens a memory file. For that reason the host needs a POSIX filesystem, and Windows hosts are not supported for memory stores in self-hosted sandboxes (a beta feature on the Claude API). When you pick a POSIX host, Anthropic recommends a case-sensitive filesystem. macOS can be used after extra setup for `/mnt/memory`, though its volumes are case-insensitive by default.